# Launch checklist: getting the credential right before a Compliance API integration ships

Work through these items before the first production run against the Claude Compliance API.

**Confirm which key you can create.** If your Claude Console organization has no parent organization, it is standalone and Compliance Access Keys (`sk-ant-api01-...`) are unavailable to it. Plan instead on a Console Admin API key (`sk-ant-admin01-...`) created while the Compliance API is enabled, which can query the Activity Feed.

**List every scope before creating a Compliance Access Key.** Nothing can be added afterward. Discovering a missing scope later means issuing a second key and switching the integration to it.

**Save the whole secret immediately.** It appears in full only once. A copy that was cut short or changed in storage matches no usable key and yields `API key is invalid.` Compare what the client sends with what you stored, and create a new key if the stored value is itself wrong.

**Handle 401 and 403 on separate paths.**

| Status | `error.type` | What it says |
| --- | --- | --- |
| 401 | `authentication_error` | The key does not authenticate |
| 403 | `permission_error` | The key is valid but lacks a scope the endpoint accepts |

Branch on the status and type, because message wording might change.

**Log the full message for the person on call.** A scope error states what the key holds after `Got:`. A read endpoint then offers alternatives after `Needed one of:`, while a delete endpoint names its required scope after `Needed:`. For example:

```text
Missing required scopes. Got: ['read:compliance_user_data'] Needed one of: ['read:compliance_activities', 'read:org_audit']
```